**Reading what happened in a Managed Agents session**

An application that needs a session's history, such as the user's messages and the agent's replies, sends a GET request to the session's `events` path. On the Claude API that address is `https://api.anthropic.com/v1/sessions/$SESSION_ID/events`, with the session's ID in place of `$SESSION_ID`. The general route is:

```
GET /v1/sessions/{session_id}/events
```

This operation is named List Events, and it belongs to the Claude Managed Agents API, which is in beta.